**Moving a Java web search integration to Foundry on Azure**

*Our service calls a Claude 4.6 model with `WebSearchTool20260318`. We're about to run it on a Foundry deployment hosted on Azure. Same model generation, so the tool class stays, right?*

It doesn't. The platform counts as much as the model generation. In the Anthropic Java SDK, `WebSearchTool20260318` (from `com.anthropic.models.messages`) is the web search variant with dynamic filtering, and it applies to Claude 4.6 and later models, Fable and Mythos included. Three cases call for `WebSearchTool20250305` instead: models older than Claude 4.6, Vertex, and Foundry deployments hosted on Azure. Your move puts you in the third case, so switch classes for that deployment. Web search is a non-beta feature, so the request still goes through `client.messages()`.